**Configuring a default advisor without starting Claude Code**

A user who wants Opus ready as Claude's consulting model in future Claude Code sessions does not need to open a session to arrange it. Editing the settings file is enough to give the advisor tool, which is deprecated and turns off in January 2027, a lasting default. The JSON key to add is `advisorModel`, with the model as its value:

```json
{
  "advisorModel": "opus"
}
```